Prompts hold the user-controlled position among the server primitives of the Model Context Protocol (MCP), specification version 2026-07-28. They are interactive templates, and they are invoked by user choice. That sets them apart from the other two building blocks an MCP server provides: the application controls Resources, and the language model controls Tools.